When an Admin API call in a Claude Console organization could alter who has access, reduce the organization's protections, or relocate its data, authenticate it with an access token that has the `org:admin` scope. The reason is the token's short lifetime, which limits the damage from a leak. Claude Platform calls this group of requests "sensitive actions." Removing a member is one, and turning the Compliance API on or off is another.